Suppose you have turned your own PR Steward option to **Off** and want auto-fix, from a Claude Code cloud session, on a GitHub pull request that PR Steward began watching earlier. The option alone doesn't free that pull request, and an auto-fix request fails while PR Steward watches it. What remains is to stop PR Steward on that specific pull request.